# How to Create a Confluence Page with the v2 REST API

These steps follow the confluence-api skill in the confluence plugin of Anthropic's claude-tag-plugins repository.

**1. Set up the request.** Calls go to `${CONFLUENCE_BASE}`, the site's `/wiki` root, such as `https://your-domain.atlassian.net/wiki`. Credentials travel as `Authorization: Basic <base64(email:api_token)>`, which `curl -u` produces. Send `Accept: application/json`, and add `Content-Type: application/json` whenever the request has a body, as a create request does.

**2. Find the space ID.** The v2 API wants a number here, and the string key is not the ID. Calling `GET /api/v2/spaces?keys=ENG` looks up the ID from the key, with ENG standing in for the real key.

**3. Choose a body representation.** On writes, the format is named in `body.representation`; on GET requests it is chosen with `?body-format=X`. Two formats can be both read and written: `storage`, a string of XHTML with `<ac:...>` macros, and `atlas_doc_format`. A third, `wiki`, is legacy wiki markup that is write-only and deprecated.

**4. Send the request.** Use `POST /api/v2/pages`. The IDs, title and text below are placeholders.

```
curl -u "email:api_token" -X POST \
  -H "Accept: application/json" -H "Content-Type: application/json" \
  "${CONFLUENCE_BASE}/api/v2/pages" \
  -d '{"spaceId":"12345","status":"current","title":"Release notes",
       "parentId":"67890",
       "body":{"representation":"storage","value":"<p>First entry</p>"}}'
```

Both `spaceId` and `parentId` are numeric strings, which is why they appear in quotes. The `status` field takes `current` or `draft`. The title must be unique within the space.